Before approving a trial, a solutions architect at a health plan wants to know what happens between loading claims and getting a report, and where a language model comes in. The fraud-detection skill in Anthropic's Claude for Healthcare plugin runs three stages over the claims database `corpus.duckdb`.

Stage one, Detect, runs deterministic detectors and makes no model calls. Stage two, Adjudicate, applies a large language model (LLM) judge to each finding from the gray-area detectors. Stage three, Synthesize, writes provider narratives and novel leads. The pipeline ends in a dashboard, referral packets and xlsx files.

The model therefore enters only after the rule-based stage has produced its findings. The architect can find the full detector grid, data lineage and design rationale in the skill's `ARCHITECTURE.html` file.